**What Triggers a Managed Agents Deployment Run**

The Claude API beta includes two Managed Agents types that deal with the origin of a deployment run. One gives the kind of trigger as a short string, and the other describes the trigger together with metadata specific to it.

The first is `BetaManagedAgentsTriggerType`, which states what triggered a deployment run. It has two possible values:

```
BetaManagedAgentsTriggerType = "schedule" or "manual"
```

A value of `"schedule"` means that the run was fired by the deployment's cron schedule. A value of `"manual"` means that the run was started manually, by creating a session directly against the deployment. The two values therefore separate runs that the cron schedule fired from runs that began with a directly created session.

The second type is `BetaManagedAgentsTriggerContext`. It also describes what triggered a deployment run, and it adds trigger-specific metadata. This type is a union, meaning that a value of it takes one of two forms:

```
BetaManagedAgentsTriggerContext = BetaManagedAgentsScheduleTriggerContext or BetaManagedAgentsManualTriggerContext
```

The names of the union's members echo the two trigger values: `BetaManagedAgentsScheduleTriggerContext` carries the word "Schedule" and `BetaManagedAgentsManualTriggerContext` carries the word "Manual". Both types are documented on the Deployment Runs page of the Claude API beta reference, and both concern the same question of how a run began. They differ in shape, since `BetaManagedAgentsTriggerType` is one of two strings and `BetaManagedAgentsTriggerContext` is one of two named context types.